`[reviewer model]` is the placeholder in the Claude Code Migration Kit's 00b judge-setup prompt that sets which model runs the two adversarial reviewers, who check that rewritten tests haven't weakened any assertion. Its value comes from the Model plan signed off at the feasibility gate. The prompt's wording is: "Run them on [reviewer model], per the Model plan — inheriting the session default is a deviation; log it."